Step 3 of the k12-lesson-differentiation skill (Anthropic's anthropics/k12-teacher-skills repository) has Claude apply all eight rules, R1–R8, from the subject reference file to every differentiated lesson. They are output structure (R1), standard scope preservation (R2), tier entry points (R3), below-level scaffolds with a density cap (R4), required pedagogical infrastructure (R5), invisible modifications (R6), within-level progressive scaffolding (R7), and scope/defaults (R8). The structure is shared across subjects, while scaffold types, tier entry points and extension quality tests differ by subject.